**Comparing Three Analysis Components in Market Researcher**

Three components of the Market Researcher plugin in the Claude marketplace examine an industry and its companies, and each delivers a different kind of document.

| | sector-overview | competitive-analysis | comps-analysis |
|---|---|---|---|
| Deliverable | Industry and sector landscape reports | Competitive landscape decks | Comparable company analyses in Excel/spreadsheet format |
| Coverage | Market dynamics, competitive positioning, key players, thematic trends | Market positioning, competitor deep-dives, comparative analysis, strategic synthesis | Operating metrics, valuation multiples, statistical benchmarking |
| Uses named in the listing | Client requests, sector initiations | When the user asks for a competitive landscape | Public company valuation |

The first two overlap on positioning. The sector-overview component lists competitive positioning as one of four topics in a comprehensive report about a whole industry or sector. The competitive-analysis component is a framework for building decks, and it places market positioning beside deep-dives on competitors, comparative analysis and a strategic synthesis.

The comps-analysis component is the one whose stated format is a spreadsheet. A comparable company analysis, or "comps," sets companies side by side, and this component does so with operating metrics, valuation multiples and statistical benchmarking. The plugin's listing describes these analyses as "institutional-grade," which is the listing's own wording.

Format is the quickest way to tell the three apart: sector-overview creates a report, competitive-analysis structures a deck, and comps-analysis builds a spreadsheet.